**Q: We'll end up with lots of Managed Agents vaults, one for each person using our app. Can a vault record whose it is, using the user ID from our database?**

Yes. When you create a vault (the credential store of Claude Managed Agents, in beta) with the Go SDK, `anthropic.BetaVaultNewParams` accepts a label and a metadata map. `DisplayName` can hold the end user's name, and `Metadata`, a `map[string]string`, can link the vault to the ID that the user has in your own system:

```go
vault, err := client.Beta.Vaults.New(ctx, anthropic.BetaVaultNewParams{
    DisplayName: "Alice",
    Metadata:    map[string]string{"external_user_id": "usr_abc123"},
})
if err != nil {
    panic(err)
}
```

Here the vault is labeled "Alice" and tied to `usr_abc123`. The returned `vault.ID` is what you use when adding credentials or attaching the vault to a session.